**Migrating many files with Claude Code, one run each**

To apply the same migration across a list of files, begin with just three, adjust the prompt based on what fails, and only then process the remainder. Each file's run has three possible endings: the reply `OK`, the reply `FAIL`, or an error exit from hitting the turn limit. In bash, the pattern is a `for` loop around `claude --bare -p`, which needs credentials other than a claude.ai login, such as `ANTHROPIC_API_KEY`:

```bash
for file in $(cat files.txt); do
  claude --bare -p "Migrate $file to the new logger API and commit. Reply OK or FAIL." \
    --allowedTools "Read,Edit,Bash(git add *),Bash(git commit *)" \
    --permission-mode dontAsk \
    --max-turns 20
done
```